Two minutes before a cached federated access token expires, the Anthropic SDK tries to get a new one by repeating the token exchange. Starting that early gives Workload Identity Federation workloads some tolerance for a network problem: when the token endpoint cannot be reached, Claude API requests continue on the cached token, which has roughly another 90 seconds of usable validity. This attempt at expiry minus 120 seconds is known as the advisory refresh, and a stricter mandatory refresh follows at expiry minus 30 seconds.